**We added a model-switch scenario to our Claude preserved-thinking suite and the build broke, though nobody touched history handling. Real regression?**

Probably not, if the test demands an empty `input_transformations` array. That array, returned by the Claude API under the beta header `thinking-binding-controls-2026-08-01`, lists dropped or invalid thinking blocks for several reasons. After a model switch, entries with `model_binding_mismatch` or `organization_binding_mismatch` are expected, so an emptiness assertion goes red on correct code.

The reason that points at your code is `prefix_binding_mismatch`: content before a thinking block differs from what the block recorded. Fail on that alone. In the Python SDK:

```python
entries = response.input_transformations or []
bad = [
    entry for entry in entries
    if entry.type == "thinking_dropped" and entry.reason == "prefix_binding_mismatch"
]
assert not bad
```

This filter assumes that requests set `prefix_mismatch_behavior` to `"drop_block"`.